**What exactly is Tenable Hexa AI, and how does it relate to Tenable One?**

Tenable Hexa AI is the agentic AI engine of the Tenable One Exposure Management Platform. Tenable One is the platform, and Hexa AI is the engine within it that orchestrates a fleet of autonomous AI agents to carry out security work. The product has a listing on Claude Marketplace, where it appears under the label "AI-powered Exposure Management" and is marked as powered by Claude. That listing summarizes its purpose as automating complex security workflows and turning exposure intelligence into continuous action.